A custom tool is one that you define for Claude from three parts: a name, a description and an input schema. Execution stays on your side. Claude asks to call the tool, and your code runs it and returns the result. A related Claude Platform feature, parallel tool use, means that a single response from Claude can contain calls to several tools.